Anthropic's artifacts announcement of June 25, 2025 offered three example apps for people getting started: a personalized storytelling app, a coding tutor that adjusts to different learning styles, and a creative writing assistant. For each of them the instruction was the same: "Just describe your idea to Claude." Artifacts are the shareable apps, tools and games that Claude creates from such descriptions.